When an organization wants a Claude plugin fitted to its own tools and workflows, either by building a new one or by adapting an existing one, Anthropic provides a plugin for that job. No connectors are listed for it. The plugin is cowork-plugin-management, found alongside role plugins such as sales and finance in anthropics/knowledge-work-plugins.